**I need to switch on a tool I declared earlier and also hand Claude a brand-new one. Two system messages?**

One is enough. In the Claude API, a system message's `content` array can hold several `tool_addition` blocks. A `tool_reference` offers an already declared tool by name, and a `tool_definition` defines a new tool in full:

```json
{
  "role": "system",
  "content": [
    {
      "type": "tool_addition",
      "tool": { "type": "tool_reference", "name": "search_tickets" }
    },
    {
      "type": "tool_addition",
      "tool": {
        "type": "tool_definition",
        "definition": {
          "name": "get_weather",
          "description": "Get the current weather in a city.",
          "input_schema": {
            "type": "object",
            "properties": { "city": { "type": "string" } },
            "required": ["city"]
          }
        }
      }
    }
  ]
}
```

Because this message includes a `tool_definition`, the request needs the `inline-tools-2026-09-15` beta header.